A re-render, in preserved thinking on the Claude API, includes any change to a tool's description or schema text between requests of one conversation. A refreshed token, a date, a live listing or a version string embedded in a description all qualify. Each `thinking` block's `signature` records the set of `tools` on models like Claude Fable 5.2 and Opus 5.5, so such a change loses the reasoning (`drop_block`) or fails the request (`error`). Freeze that text for the life of the conversation.